Failure in background compaction, the Claude API beta that summarizes a conversation while it continues, includes any response whose `stop_reason` is something other than `"compaction"`. Such a response contains no summary, so there is nothing to swap in. The application keeps its full history exactly as it was. Since a failed request is no longer pending, the rule against overlapping compaction requests does not block the application any more, and it may start a new compaction request.